"How long will it take?" asks the product manager of a board-game rules assistant that is leaving Amazon Bedrock for Claude Platform on AWS, the Anthropic-operated offering. The developer inherited the code and can't say yet.

The hostname in the code answers most of the question, because there are two starting points:

- `bedrock-mantle.{region}.api.aws` means Claude in Amazon Bedrock (`bedrock-mantle`), which serves the Messages API at `/anthropic/v1/messages`. Request bodies are already in the right format. The work is the base URL, SigV4 service name, model IDs and the added `anthropic-workspace-id` header.
- `bedrock-runtime.{region}.amazonaws.com` means Claude on Amazon Bedrock (`bedrock-runtime`), with the InvokeModel and Converse APIs. On top of those same kinds of changes, the request and response shapes have to be rewritten into the Messages API format.

Only the second case needs time budgeted for reshaping payloads and the code that parses replies.